**Checking which skills Claude can use**

To keep Claude from using a particular skill (a set of specialized knowledge and workflows), flip the switch beside it to off, and Claude no longer has access to it. The same list tells you when a skill was enabled or uploaded and briefly describes its purpose. It covers both your uploaded custom skills and the Anthropic skills that Anthropic creates, tests, and maintains. You find it at Customize > Skills.